With the browser on the left monitor and an editor on the right, a developer for a language-exchange app is about to transcribe an agent's settings by hand: the model, the prompt, each tool, each skill. She is guessing at what the request body should look like and expects to get something wrong.

No guessing is needed, because the Claude Console agent builder for Claude Managed Agents (beta) shows the equivalent API request while she configures the agent. The request appears as she works through the model and system prompt, MCP servers, tools and skills. Once she is satisfied with the configuration, she copies that request into her code. It also shows her how each visual setting is expressed in the API, which helps when she later edits the definition in code.